**`/status` and the removed sandbox banner**

`/status` remained a place to check sandbox status in Claude Code after version 2.1.157 (May 29, 2026) removed the startup banner that read "bash commands will be sandboxed". The release took away the message at launch, while sandbox status continued to appear in `/status` and also whenever a command was blocked.

```text
/status
```